Someone who pays for Claude Pro every month and wants to reduce the cost has a direct way to do so: move the subscription to a yearly billing period. This option is called annual billing, and it appears on the upgrade page as "Get Pro annual plan." To reach that page, the subscriber opens Settings > Billing and clicks "Adjust plan" beside the Pro subscription details.